Halfway through reorganizing a hotel housekeeping-rota codebase, the assistant goes quiet. The Java service that launched it only prints text output, and the developer assumes the run has hung.

The agent was created in Claude Managed Agents with the `auto` permission policy, available in Java SDK 2.63.0 and later. A permission policy governs whether tool calls go ahead, and under `auto` a call can stop and wait for the developer's approval. That answer comes from the event loop that streams the session's events, so the service has to respond to paused calls there.

Which answer to give depends on who is present. If nobody is watching the run, the loop should reply `deny`. Replying `allow` to every paused call must never be used as a shortcut to keep the run moving.